A game studio's build assistant runs on Claude Managed Agents, with dependencies pinned long ago. A developer wants it to answer questions while long builds run, but can't find the option in the installed SDK, and the command-line tool doesn't have it either.

The option is `async_tools`, the field that lets the agent keep working and answer messages while tool calls run. Older versions of the SDK and the `ant` CLI don't have it, so the developer needs the latest version of whichever one creates the sessions. In the latest Python SDK, `client.beta.sessions.create` accepts `async_tools={"type": "enabled"}`.

The side that serves the calls needs attention too. If `EnvironmentWorker` or the session tool runner serves the studio's tool calls, update it before using async tools. The order is to upgrade those components first, then create sessions with the field on a supported model.